**Our lead says Claude Opus 5.5 at `high` should match Claude Fable 5.2 at `medium`, since more effort cancels out a bigger model. True?**

It didn't on Anthropic's internal defect-search benchmark, which hides 130 bugs in about 22 million tokens of Python and scores mean F1 (a 0-to-1 balance of precision and recall) over ten runs on Claude Managed Agents. Working alone at `medium` effort, Claude Fable 5.2 reached 0.877 for $378 USD per run. That was 2.7 points above Claude Opus 5.5 alone at `high` (95% interval 1.5 to 3.8), for 1.6 times the cost. Against Claude Opus 5.5 alone at `medium`, the lead was 5.0 points (3.6 to 6.3), for 1.9 times the cost. Claude Fable 5.2's runs took place on November 3 to 4, 2026, before its release.